**Incident review: a Ruby report job that quit its Managed Agents session too early**

*This is a teaching scenario for Claude Managed Agents with the Ruby SDK (`client.beta`).*

**What happened.** A job asked an agent to summarize a repository, printed a partial log and exited while the session still had work open.

**The code at fault.**

```ruby
client.beta.sessions.events.send_(session.id, events: [{
  type: "user.message",
  content: [{type: "text", text: "Summarize the repo"}]
}])
stream = client.beta.sessions.events.stream_events(session.id)
stream.each do |event|
  break if [:"session.status_idle", :"session.error"].include?(event.type)
end
```

**Finding 1: the stream opened late.** A stream delivers only events that occur after it opens. Anything emitted between the `send_` call and the `stream_events` call never reached this stream. The two calls have to be swapped.

**Finding 2: every idle event counted as completion.** An idle session whose stop reason is `requires_action` is waiting for the client. The loop should stay on the stream and answer each pending call when that call's own event arrives.

**Finding 3: an error ended the loop.** After `session.error` the session's work can still be open, so the handler should log the problem and read on. The message is read nil-safely.

**Finding 4: termination had no branch.** There are two exits: `session.status_terminated`, and `session.status_idle` with any stop reason other than `:requires_action`.

**Corrected exit handling**, with the tool-approval branch omitted:

```ruby
stream = client.beta.sessions.events.stream_events(session.id)
# send the user.message here

stream.each do |event|
  case event.type
  in :"session.status_idle"
    break unless event.stop_reason.type == :requires_action
  in :"session.error"
    puts "\n[Error: #{event.error&.message || "unknown"}]"
  in :"session.status_terminated"
    break
  else
    # other event types
  end
end
```